A total runway of 10000000 and a monthly burn of 500000 are the values in the sample command that the Chief of Staff agent's CLAUDE.md shows in Anthropic's claude-cookbooks repository:

```bash
python scripts/simple_calculation.py 10000000 500000
```

The first number fills the `<total_runway>` position and the second fills `<monthly_burn>` in the general form, `python scripts/simple_calculation.py <total_runway> <monthly_burn>`. The program being invoked is `simple_calculation.py`, the agent's quick financial metrics calculator for runway and burn rate analysis.